A Tier 5 Zapier or iPaaS bridge, in the Claude for Manufacturing plugin's access ladder, comes with four limits to state before building. A paid plan is required, and per-task pricing means cost scales with volume. Only the triggers and actions the connector exposes are available, usually a fraction of the underlying API. Polling means latency of minutes, not real-time. Finally, another vendor sits in the data path, which in regulated manufacturing (aerospace, medical, defense) is a security and data-processing question that the customer's IT has to sign off on.